Claude Meetings comes with an instruction from Anthropic about transcription. The November 12, 2026 beta announcement says: "Before you add Claude or turn on auto-join, make sure everyone on your calls is okay with being transcribed." The feature puts Claude into Google Meet calls as a visible participant that writes notes and action items, and it is rolling out on Claude Team and Enterprise plans.